Before launch, the developer of a ferry-timetable agent has one secret left to store: a key for the port operator's API. He wants the tightest sensible defaults.

For each environment variable credential in a Claude Managed Agents (beta) vault, Anthropic recommends two settings. The first is header-only injection through `injection_location` (Java and PHP: `injectionLocation`; C# and Go: `InjectionLocation`):

```json
{"header": true, "body": false}
```

The second is `limited` `networking` on the credential, listing the exact hosts that the key is for.

One check comes first: does the port operator read the key from a request header? Sandbox code holds only a placeholder, which Managed Agents replaces in the enabled locations. A service that expects the key in the body would receive the placeholder and reject the request. These credentials apply to cloud environments and are not available with self-hosted sandboxes.